**Self-test: Security posture detection rules**

Answer each question about rules that a security information and event management (SIEM) system runs over Compliance API Activity Feed activities, then check the answer below it.

**1. Write the rule for a control attested as Failed, and state its purpose.**

```sql
type == "org_security_control_attestation_updated"
AND status == "control_failed"
AND actor.type != "system_actor"
```

It alerts so that someone follows up on the control.

**2. What goes wrong if the last line is deleted?**
Automatic changes start to match. When an attestation ends on its own (`lapsed`), the `status` is kept, although no person made a decision. The accepted-risk rule excludes `system_actor` on the same grounds: a lapse is not an acceptance.

**3. You want to see the allowlist rule, which alerts on attestation changes by people not on your list, fire once. Whom and what do you pick?**
Pick a person who can attest and is not on the list, and a control that has no attestation and whose result no one depends on. The person attests and then clears the attestation. Until it is cleared, it can change that control's result.

**4. A few minutes after that test, neither activity is in the SIEM. Should a rule alert on the gap?**
No. Both test activities can take a while to reach the Activity Feed. More generally, an activity you have not stored may be late or may be a change that the feed does not record, so rules fire only on stored activities.

**5. What must a rule do before counting activities?**
It deduplicates them by `id`.